**How does Plintify's cronoprogramma skill work out durations?**

It derives them from labour. The `cronoprogramma` skill of the Plintify plugin for Claude builds the cronoprogramma dei lavori (works schedule) the way a designer or a contractor does. Plintify's marketplace listing gives the formula for uomini-giorno, or man-days:

```
uomini-giorno = importo × incidenza ÷ costo giornaliero dell'operaio
```

In English, man-days equal the amount multiplied by the labour incidence, divided by the worker's daily cost. The durations in the schedule are then obtained from that man-day figure.